**The `partial_json` field**

`partial_json` holds a fragment of JSON, as a string, in a streamed Claude Messages API response. It appears in deltas of type `input_json_delta`, which are the deltas used for `tool_use` content blocks (the blocks in which Claude requests a tool call).

```json
{"type": "content_block_delta","index": 1,"delta": {"type": "input_json_delta","partial_json": "{\"location\": \"San Fra"}}
```

The value in this event breaks off inside the city name and has no closing brace, so it is not a complete JSON object by itself.